**Q: We're an enterprise collecting Claude Code data through OpenTelemetry, and we'd like our developers' answers to the session quality survey. How do we turn the survey back on?**

Claude Code has an environment variable for exactly this setup: `CLAUDE_CODE_ENABLE_FEEDBACK_SURVEY_FOR_OTEL`. It was added in version 2.1.136, released May 8, 2026, to re-enable the session quality survey for enterprises that capture the responses through OpenTelemetry (OTel). Set it in the environment where your developers run Claude Code. Make sure their installations are on 2.1.136 or later, which each person can confirm with `claude --version`.